**Q: Shared skills for coding agents: any concrete example from DoorDash?**

The example that DoorDash co-founder Andy Fang gave Boris Cherny in their Office Hours conversation comes from mobile development. That team put together skills, meaning reusable routines that an engineer can call, which make it really easy to spin up the simulator and test particular workflows. Fang said this work would be "super manual and annoying" for an engineer to instrument personally, and that it had become a skill that can be called and run in the background. More generally, he counted standardizing skills across a team among the things that were really helpful in DoorDash's AI adoption.